**What's the difference between `platform_memory_updated` and `platform_memory_store_updated`?**

*I'm new to the Compliance API and these look like duplicates to me.*

They describe different objects. In the activity feed (`GET /v1/compliance/activities`), `platform_memory_updated` is about an individual agent memory document and means its content or path changed. Its siblings are `platform_memory_created` and `platform_memory_deleted`.

`platform_memory_store_updated` is about an agent memory store, and it is recorded when the store's name, description or metadata changes. The other store-level types are `platform_memory_store_created`, `platform_memory_store_archived` and `platform_memory_store_deleted`. So if you want to know when a store was renamed, filter `activity_types[]` on the store type, and if you want to know when a document's text was edited, use `platform_memory_updated`.